No error appears, and no picture appears either. A junior engineer building a video room for a fitness studio fetches the media stream as soon as the page loads, so the camera will be ready early, and nothing happens.

The Zoom plugin's Video SDK runbook, in Anthropic's `knowledge-work-plugins` repository, covers this. It gives a required order for the Zoom Video SDK lifecycle:

1. `createClient()`
2. `init()`
3. `join()`
4. `getMediaStream()`
5. `startAudio()` / `startVideo()`

The runbook warns that calling stream APIs before `join()` causes silent failures, which matches what the engineer sees. The fix is to move the stream work later: create the client, initialize it, join the session, and only then call `getMediaStream()`, followed by `startAudio()` or `startVideo()`.